**Can I save allowance on Claude for Government by dropping to a smaller model halfway through a long chat?**

It may work against you. Changing the model in a long conversation can use extra allowance, and so can changing the **Effort** level, which is a setting in Claude Desktop's model picker.

The better approach is to choose the model before you begin the conversation. When the work is simple, select a smaller model or a lower **Effort** level in the Claude Desktop model picker at the start. That helps your Claude for Government allowance last longer without the possible extra cost of switching partway through a lengthy exchange.